After a migration to a community-built HTTP client, the backup answers in a tax-question helper stop following its reasoning and speed settings. The primary model's answers are unaffected, and nothing errors.

A look at the outgoing JSON shows entries like this in the `fallbacks` list:

```json
{"model": "<permitted fallback model>", "thinking": null, "output_config": null, "speed": null}
```

The new client writes unset fields as `null`. In server-side fallback under the Claude API beta `server-side-fallback-2026-07-01`, `null` on an entry means "skip the request's value and use this model's default." A library with that habit therefore clears the request's `thinking`, `speed`, effort, and task budget on every entry.

The fix is to omit unset keys from each entry when serializing. The SDK leaves unset fields out, so requests built with it don't have this problem.